A product analyst's team uses Datadog and PostHog and wants agents to take actions in both. Her manager sets one condition: for any request, the team must be able to say which agent made it.

Workload Authorization Grant (WAG) meets that condition. It is an open standard built on OAuth under which each agent gets its own short-lived credential from its platform. MCP servers accept WAGs so that agents can take actions in them, with every request tied to a specific agent. Anthropic's December 8, 2026 announcement names Datadog and PostHog as supporting WAG in their MCP servers, which covers both of the analyst's tools. The credential itself comes from an agent platform, such as Claude Tag or Claude Managed Agents, both of which supported WAG in beta on that date.